Tomás, a marketing analyst whose company uses Claude Enterprise, is brainstorming campaign themes with Claude. Midway through, he wants last month's results file analyzed and a spreadsheet built, and he expects to start over somewhere else and explain the context again.

With the unified Claude experience (Chat and Cowork merged into one) turned on, he just asks. Every conversation starts as a chat, and Claude makes the call to upgrade it to a workspace when the task needs to run code, create or edit files, analyze a dataset, or work across connected tools. The same conversation continues in an isolated cloud sandbox managed by Anthropic, and Claude returns the finished work for Tomás to review. For questions, brainstorming, and summarizing text he pastes in, Claude usually stays in chat.